**Stop mechanisms for sessions versus scheduled deployments**

Claude Managed Agents has two kinds of work to stop on Claude Models on Google Cloud (Anthropic managed), and each has its own method. A scheduled deployment (beta) is stopped by pausing it, updating it or archiving it. A running session is stopped by sending it a `user.interrupt` event. Revoking the creator's Google Cloud access is not a stop method for either one, since access is checked only at creation. Claude Models on Google Cloud (Anthropic managed) is the Claude API that Anthropic operates and that a Google Cloud project calls.